A developer who needs the WebSocket protocol details for receiving media over Zoom RTMS, such as how to handshake, which message numbers mean what and how to keep a stream alive, can find them in the partner-built Zoom Plugin for Claude. That plugin, which helps plan, build and debug Zoom integrations, lives in the `anthropics/knowledge-work-plugins` repository, and the file in question is `partner-built/zoom-plugin/skills/rtms/references/connection.md`.